Output ownership and the downstream regulatory chain are the last two AI/ML steps in saas-msa-review, a skill in Anthropic's commercial-legal plugin (claude-for-legal repository). Where a SaaS product generates AI output, Claude asks who owns the outputs and whether the vendor can use them as training examples, and checks the subprocessor list and data flow for customer data sent to a third-party LLM (OpenAI, Anthropic, Google). It then asks whether the vendor's AI use of data exposes the customer, citing EU AI Act deployer obligations, FTC §5 undisclosed data-sharing exposure (*FTC v. Humor Rainbow/OkCupid*), and state AI laws.